**Content moderation: definition**

Content moderation, in the Claude Cookbook guide "Content policy enforcement with Claude", is the process of checking content against a written policy before it goes out and then deciding what happens to it. Three outcomes are possible: publish, reject, or send to a human reviewer. The content may be user comments, seller listings, ad creatives or marketing campaigns. The guide identifies one central tension: people write policy in prose, but enforcement has to be consistent, cheap and auditable.